Every other system at Femi's fintech startup reports into one security dashboard. The exception is the work employees delegate to Claude: he can't see which files were opened, which tools were called, or who clicked approve. So far he has relied on asking around in standups.

OpenTelemetry support in Claude Cowork closes that gap. Owners on Team and Enterprise plans can stream Cowork events through OpenTelemetry to their SIEM (security information and event management system) and observability tools. Security teams gain visibility into tool calls, file access, human approval decisions, and more. Femi works in security but isn't an owner, so he asks the organization's owner to set up the stream.

One limit belongs in his notes: OpenTelemetry streaming doesn't replace audit logging for compliance purposes. It gives his team visibility, and it shouldn't be presented as the audit log.